**A missing card and an error message mean different things**

Someone at a pest-control routing startup opens the Amazon Bedrock console, finds no card for the program they were told to join, and concludes that the account was turned down.

An empty page isn't a refusal. When **Trusted access programs** doesn't show the Zero Data Retention for Platforms program, which lets a company offer zero data retention (ZDR) to end customers, or lacks the **Request access** button, switch to the AWS CLI. The same goes for a missing **Opt in** button later on.

```bash
aws bedrock start-trusted-access-program-account-application \
  --program-identifier anthropic-zdr-platform \
  --region us-east-1
```

This command gives the real answer. A response containing `applicationToken` means the request went through. A `ResourceNotFoundException` means that AWS doesn't offer the program to this account, and the startup then sends its AWS account ID to the Anthropic account team.